**Troubleshooting: `@claude review` also starts the Claude Code GitHub Action**

**Symptom.** You comment `@claude review` on a GitHub pull request to ask Claude Code Review for a single pass over the whole pull request. The **Claude Code Review** check run appears with the title **Code review queued...**, as expected, but the repository's Claude Code GitHub Action workflow starts too.

**Cause.** Two separate things are listening to the same comment. Code Review is a managed service that an Owner or Claude Ship admin turns on for your Claude organization's repositories; those roles also choose when reviews run and at what level. The Claude Code GitHub Action is run by a workflow in the repository. When the Action runs in interactive mode with its default trigger phrase, `@claude`, a comment of `@claude review` contains that phrase, so the Action starts along with the review.

**Fix.** Move the Action to a phrase of its own. Two edits are needed:

1. Set the Action's `trigger_phrase` input to a different phrase, for example `/assist`.
2. Find the `if` condition in the workflow and replace each `@claude` in it with the new phrase, so that the Action starts on that phrase instead. Check the whole condition, because `@claude` may appear more than once.

**Verify.** On an open pull request where you have write, maintain, or admin permission, post a new top-level comment that begins with `@claude review`. The **Claude Code Review** check run should appear, and the Action should stay idle. If a review is already running on the latest commit, wait for it to finish before requesting another. Then post a comment with the new phrase to confirm that the Action starts on it.